Two placeholders are still empty in the setup notes for a ferry operator's timetable assistant: one for a hostname and one for a secret string. The developer has created a link between Claude and the private timetable server but has not found where those values are shown.

With MCP tunnels on Claude Platform (research preview, access by request), both appear when the tunnel is opened in the Claude Console, in its **Connection** section. **Domain** looks like `abcd1234.tunnel.anthropic.com`. **Token** is revealed by clicking the eye icon and looks like `eyJ...`.

The MCP tunnels quickstart stores them in the environment variables `TUNNEL_DOMAIN` and `TUNNEL_TOKEN`. On macOS or Linux:

```bash
export TUNNEL_DOMAIN=YOUR_TUNNEL_DOMAIN_HERE
export TUNNEL_TOKEN='eyJ...'
```

In Windows PowerShell:

```powershell
$env:TUNNEL_DOMAIN = "YOUR_TUNNEL_DOMAIN_HERE"
$env:TUNNEL_TOKEN  = "eyJ..."
```